**Returning file contents to the memory tool**

*When Claude views a single memory file, do I send back the raw text, or does it get wrapped in something?*

In Anthropic's example for the Claude API memory tool, the application adds a header and line numbers. For a `view` of `/memories/customer_service_guidelines.xml`, the `tool_result` content begins with "Here's the content of /memories/customer_service_guidelines.xml with line numbers:". The file's lines follow, and each one is preceded by a space-padded line number and a tab:

```json
{
  "type": "tool_result",
  "tool_use_id": "toolu_01D5E6F7G8H9I0J1K2L3M4N5",
  "content": "Here's the content of /memories/customer_service_guidelines.xml with line numbers:\n     1\t<guidelines>\n     2\t<addressing_customers>\n     3\t- Always address customers by their first name\n     4\t- Use empathetic language\n..."
}
```

The first line of the file is thus rendered as `     1\t<guidelines>`, with numbering starting at 1.